Rosa owns a regional catering business and suspects that work gets stuck somewhere between taking orders and sending invoices. She wants something inside the AI assistant she already uses that can study how her business operates and help her decide what to fix.

FDE App is a plugin listed in the Claude marketplace at claude.com/marketplace/plugins/ai-operations-consultant. FDE stands for Forward Deployed Engineer, and the listing describes the plugin as one that works "in your own Claude or Codex." By the listing's account, it maps how a company really runs, ranks what slows it down, and plans, values and rolls out improvements. That sequence matches Rosa's need: first a picture of her operations, then a ranking of the slowdowns, then a plan. To get it, she opens the marketplace page and uses the "Add to Claude" link.